**Which Zoom API errors to retry, and how long to pause**

Server errors (status 500 or above) and rate limiting (status 429) are treated as retryable, and any other error is rethrown at once, as is the error from the last attempt. The pause doubles from a base delay and gains jitter, a random addition of up to 1000 ms:

```javascript
const isRetryable = error.status >= 500 || error.status === 429;
const delay = baseDelay * Math.pow(2, attempt - 1);
const jitter = Math.random() * 1000;  // Add randomness
```

These rules make up `retryWithBackoff(fn, maxRetries = 3, baseDelay = 1000)` in the Zoom plugin's common-errors reference, found in Anthropic's knowledge-work-plugins repository.